Three days after a software company reported, a hedge fund analyst pulls the average forecast from a data terminal and wonders whether that number is fair to compare against. The earnings-analysis skill, in the earnings-reviewer plugin of Anthropic's financial-services repository, marks this point as critical.

Beat/miss analysis compares reported results with consensus estimates, and the skill says those estimates must date from before the earnings release. It names Bloomberg, FactSet, Refinitiv and Yahoo Finance as sources. To make sure the consensus is pre-announcement, it tells Claude to look for an "as of" date that precedes the earnings release. A figure stamped after the announcement does not meet that condition, so the analyst needs the earlier snapshot.